Before an integrated financial model is sent to a client or an investment committee (IC), it calls for the most thorough review available. For discounted cash flow (DCF), leveraged buyout (LBO), 3-statement, merger and comps workbooks, that review classifies the model type, with custom as a further category, and then applies integrity checks that the narrower selection and sheet scopes skip. This level is the model scope of the `audit-xls` skill, found in the earnings-reviewer plugin in Anthropic's anthropics/financial-services repository.